**A skill in everyone's list that users can disable but not remove**

Some skills in a Claude Team or Enterprise organization appear for every member, can be switched off by an individual, and can't be removed by that individual. No approval request precedes them, since an owner uploaded them directly, and nobody other than an owner is able to distribute a skill by this route. These are owner-provisioned skills. An owner who wants one approved workflow in all members' skills lists would provision it in this way.